# Claude Cowork: five common beliefs, corrected

Claude Cowork is the paid-plan feature in which Claude executes multi-step tasks for you.

**"The code Claude writes runs on my laptop."** It runs on Anthropic's servers. Shell commands and code stay in an isolated environment that is separate from your computer and your network. That isolation shields your machine, but Claude can still read and do everything permitted by the access you've granted.

**"A task costs the same as a question."** Multi-step tasks use more of your usage, since each step consumes tokens. Running code, creating files, and working in your connected apps or browser all add steps.

**"If I hit limits, I should split work into many tasks or keep one long conversation."** Related work belongs together in one task. Unrelated work belongs in a new conversation, which spares Claude extra context. It also helps to say when a quick answer is enough and you don't want a file or finished deliverable. **Settings > Usage** shows your usage.

**"A plugin added for Cowork works only in Cowork."** A plugin packages skills, connectors, and sub-agents to tailor Claude to your role, team, and company. It is stored with your account, so chat and Claude Code can use it too.

**"Global instructions never affect ordinary chats."** Global instructions are standing directions for Cowork sessions. In the new Claude experience, which merges chat and Cowork, they apply to every conversation. Look for them within **Instructions for Claude** at **Settings > Your Claude**, or at **Settings > Account** if you have the older Settings layout.